**The Atlar connector's tools compared by name**

The Atlar connector in the Claude marketplace, which connects Claude to the Atlar treasury platform, lists 24 tools. Most of the names begin with one of a few prefixes, and sorting by prefix shows how the set divides.

**Analytics and forecasting (five tools).** The prefix `analytics_` appears on `analytics_describe_dataset`, `analytics_raw_data` and `analytics_statistics`. The two forecasting tools share no prefix: one is `cashflow_forecast` and the other is simply `forecast`.

**Search and get (five tools).** Only one tool begins with `search_`, and that is `search_accounts`. Four begin with `get_`: `get_account_groups`, `get_payment_details`, `get_transaction_details` and `get_treasury_policies`.

**Query (fourteen tools).** The prefix `query_` marks the largest family, with more than half of all the tools. Six of the names refer to transfers, schedules, approvals and rules:

- `query_credit_transfer_batches`
- `query_credit_transfer_templates`
- `query_payment_schedules`
- `query_approval_chains`
- `query_categorization_rules`
- `query_sweeping_rules`

The other eight refer to holdings, portfolios, scenarios, parties and roles:

- `query_holdings`
- `query_holding_activities`
- `query_portfolios`
- `query_scenarios`
- `query_entities`
- `query_external_accounts`
- `query_third_parties`
- `query_roles`

A single subject can appear under more than one prefix. Accounts are named in `search_accounts`, `get_account_groups` and `query_external_accounts`, while payments are named in both `get_payment_details` and `query_payment_schedules`. Some pairs differ by only part of the name, as `query_holdings` and `query_holding_activities` do, and as the two credit transfer tools do, one ending in batches and the other in templates.